**Q: I signed in with Google in Claude Desktop, so my Code sessions over SSH reuse that login on the remote machine, right?**

Only in one setup. In Claude Desktop on 3P (third-party inference), the Google sign-in enabled by `inferenceVertexOAuthClientId` is used by Code sessions over SSH when you run Claude Models on Google Cloud, the Anthropic-managed offering, with its default scopes.

On Vertex AI (now Google Cloud's Agent Platform), or with wider scopes, the sign-in token stays on your local computer. In that case, each user runs this command on each Linux or macOS host:

```bash
gcloud auth application-default login --no-launch-browser
```